Each night, Yuki's webinar platform exports attendees to HubSpot. Some are already in the CRM and some are new, and she does not want to check each one before deciding whether to add or change it.

`POST /crm/v3/objects/{type}/batch/upsert` fits the job: the hubspot-api reference in Anthropic's claude-tag-plugins repository describes it as create-or-update keyed on a unique property. The reference gives these bodies for the five HubSpot batch endpoints, with `?` marking optional fields:

```
batch/upsert   {inputs:[{idProperty, id, properties}]}
batch/read     {inputs:[{id}], properties, propertiesWithHistory?, idProperty?}
batch/create   {inputs:[{properties, associations?}]}
batch/update   {inputs:[{id, properties, idProperty?}]}
batch/archive  {inputs:[{id}]}
```

In `upsert` and `update`, `idProperty` sits inside each input, while in `read` it sits beside `inputs`. Every call takes at most 100 inputs, and Yuki reads `status` and `errors` because results are per input.